**What does Skillfully actually do with Claude?**

Skillfully is a small recruiting company based in North America, and Anthropic profiles it in a Claude Platform customer case study. The company uses Claude to power AI job simulations: interactive exercises set in realistic workplace scenarios, where a candidate shows what they can do. These simulations sit alongside the conventional resume as a complement to it. The case study frames the goal as skills-driven hiring, meaning employers judge applicants on abilities they demonstrate in action, and it describes this approach as more equitable and effective for both employers and job seekers.